**Who sends and who accepts access tokens in MCP**

In Model Context Protocol (MCP) authorization, version 2026-07-28, one side issues requests for protected resources while acting for a resource owner, and the other side receives those requests with their access tokens and answers them. OAuth 2.1 names the requesting side the client, a role filled by the MCP client. The answering side is what OAuth 2.1 calls the resource server, and the protected MCP server fills it.